**Worked example: taking inventory of one project through the Compliance API**

An administrator wants to know what one project contains and who has been granted access to it. Anthropic's Compliance API answers both questions with a short sequence of GET requests.

```
GET /v1/compliance/apps/projects
GET /v1/compliance/apps/projects/{project_id}
GET /v1/compliance/apps/projects/{project_id}/attachments
GET /v1/compliance/apps/projects/{project_id}/collaborators
GET /v1/compliance/apps/projects/documents/{document_id}/metadata
GET /v1/compliance/apps/projects/documents/{document_id}
```

The first request lists project metadata and accepts filtering. Its results are sorted chronologically, in ascending time order by `created_at`, so older projects come before newer ones. The second request gets detailed information for the chosen project.

Next comes the content. The `attachments` request lists the files and documents attached to the project. For any one document, the administrator can call the `/metadata` path, which returns metadata without the content body, or the plain document path, which is the endpoint for getting the project document's content and detailed information. Document paths contain a `{document_id}` but no `{project_id}`.

The `collaborators` request covers access: it lists the users, groups and organization-wide grants on the project. Compliance groups have their own endpoints outside the projects path. `GET /v1/compliance/groups` lists them, `GET /v1/compliance/groups/{group_id}` gets one, and `GET /v1/compliance/groups/{group_id}/members` lists its members.

Nothing in this sequence deletes anything. Deletion for compliance purposes uses `DELETE /v1/compliance/apps/projects/{project_id}` for a project and `DELETE /v1/compliance/apps/projects/documents/{document_id}` for a document.